"Uninstall the app and install it again" is the first step in an esports organization's troubleshooting script for Slack integrations. Applied to Claude Tag, that step destroys transcripts that the team reads through the Compliance API.

Claude Tag session transcripts, returned to Claude Enterprise organizations by the remote session endpoints, have no default retention period. Four events delete them:

1. The channel is removed from Claude Tag, apart from what a channel removal leaves.
2. The channel is deleted in Slack.
3. The Slack workspace or Enterprise Grid is disconnected.
4. The Slack app is uninstalled from a workspace.

Removing the organization-wide installation from an Enterprise Grid is not on this list and does not delete them. A deleted transcript is not recoverable through the Compliance API, so the script should exclude Claude Tag from its uninstall step or export the transcripts beforehand.